The owner of a garden center wants reports in his company's colors but has no idea what their numeric codes are. With Anthropic's small-business plugin he does not need them.

The onboarding skill, `smb-onboard`, captures the brand once, from a pasted website link or a plain-words description such as "forest green and cream". It never asks for a hex code, a color picker or an upload. The brand is stored in the `## Business context` block, in its Website, Brand colors and Logo fields.

In the plugin's artifact style, every color and font is a CSS custom property, called a token. Once brand colors are stored, they override the house color tokens on every page any skill renders, automatically. When the brand is not known, the house default applies as-is. The component patterns never change in either case; only the token values do.